Nadia runs marketing for a furniture retailer and spends her week on questions that cut across channels: whether search ads and unpaid search traffic are measured fairly, whether tracking is working, why reports disagree, and where money should go. She wants help with this kind of analysis inside Claude.

One listing that covers this ground is Attribution PPC & Organic - Automations.app, a plugin in the Claude marketplace at claude.com/marketplace/plugins. PPC means pay-per-click advertising. The plugin contains 16 skills, and the listing describes them as read-only. They cover paid and organic acquisition, attribution models, tracking QA, reporting reconciliation, incrementality, and channel investment.

To get it, Nadia opens the plugin's page at https://claude.com/marketplace/plugins/attribution-ppc-organic-automations-app and selects "Add to Claude", which opens in a new tab.